Cowork, Remote Tools, Claude in Chrome, and the work across apps feature of the Office add-ins depend on the host `bridge.claudeusercontent.com`. A proxy may give that host a different outbound address from `claude.ai` and `api.anthropic.com`, and then the extra address needs its own place among the organization's allowed ranges. Staff away from the office face a simpler rule: phones on mobile data, home Wi-Fi, and laptops disconnected from the VPN are refused until they join a listed network. Both points follow from the Claude Enterprise IP allowlist, which is in beta.